Cutting roughly 30% from the cost per task came with a loss of about 2.5 points for Claude Opus 5.5 on Anthropic's SWE-bench Pro coding subset, taking `high` effort as the reference. That trade corresponds to `medium`, which is the model's default effort. A deeper cut, to about a third of the `high` cost per task, gave up about 8 points and corresponds to `low`. Both ratios were taken from costs before rounding. A team that has set Opus 5.5 to `high` therefore has two measured steps down.